**Q: How many tools does the Zoom whiteboard plugin give Claude, and what do they cover?**

Sixteen. The marketplace listing for Zoom Whiteboard for Claude names 16 tools, meaning individual actions that the plugin makes available to Claude. Judging by their names, they fall into four groups. Five tools create whiteboards, for example `create_a_whiteboard`. Four find, update or delete whiteboards, such as `list_whiteboards` and `delete_a_whiteboard`. Another four manage a whiteboard's collaborators, including `add_collaborators_for_a_whiteboard`. The last three work with whiteboard content, such as `whiteboard_content_save`. Those groups of five, four, four and three account for all 16 tools on the listing.